**Why SMB DFS links and NFS referrals stop resolving on a runner VM**

On a Claude Code runner's Linux VM set up for the self-hosted Agent Proxy (public beta), SMB DFS links and NFS referrals don't resolve host names. That follows from a deliberate step in applying the runner egress rule, which disables DNS lookups made by the kernel itself. The step must be part of the image or be followed by a reboot before the runner is launched. It writes the line `create dns_resolver * * /bin/false` to `/etc/request-key.d/dns_resolver.conf`:

```bash
echo 'create dns_resolver * * /bin/false' | sudo install -D -m 644 /dev/stdin /etc/request-key.d/dns_resolver.conf
```